**Q: Do I have to watch two different events in a Claude API stream to learn the stop reason and the output token count?**

No, a single event has both: `message_delta`, which carries message-level updates. Over raw HTTP the stream uses Server-Sent Events (SSE), and the event looks like this:

```
event: message_delta
data: {"type":"message_delta","delta":{"stop_reason":"end_turn"},"usage":{"output_tokens":12}}
```

Mind the nesting, because the two values live in sibling objects. The reason generation ended is at `delta.stop_reason`, here `end_turn`. The token count is at `usage.output_tokens`, here `12`. So `usage` sits at the top level of the payload next to `delta`, and neither `stop_reason` nor `output_tokens` is a top-level field.